**Why the build scripts of the Claude Agent SDK for Python are tested in a sandbox**

The GitHub repository anthropics/claude-agent-sdk-python holds two kinds of code, and they are checked in different ways. The SDK is a library, so a developer drives it through `import claude_agent_sdk`. The `scripts/` directory is a set of command-line programs that the release workflows run. The repository's verify skill, stored at `.claude/skills/verify/SKILL.md`, says to verify those scripts by running them, not by importing them.

The skill covers four files: `scripts/download_cli.py`, `scripts/build_wheel.py`, `scripts/update_cli_version.py` and `scripts/_cli_version_validation.py`. Its purpose is to drive the build and release scripts end-to-end without touching the network, and it is meant to be used when any of those four files changes.

The network restriction exists because of what the download script does. It shells out to the Claude Code installer, using this command or its PowerShell equivalent:

```bash
curl https://claude.ai/install.sh | bash
```

A real run overwrites the `claude` binary on the developer's machine. The skill therefore sets two prohibitions: do not run `bash install.sh`, and do not invoke `download_cli.py` with `latest` or `stable`, in any case variant, against the real network.

The safe alternative has two parts. First, stub versions of `curl`, `bash` and `powershell`, small stand-in executables, go on a temporary `PATH`. Second, the script runs under `env -i` with an isolated `HOME`. The isolated home directory is there so that `find_installed_cli()` cannot discover the developer's real binary and copy it into `src/claude_agent_sdk/_bundled/`.